**The issuer URL I registered for Claude's Workload Identity Federation points to the same server as my token's issuer, give or take a trailing slash. That can't be what's causing my 401, right?**

It can. The JWT's `iss` claim has to equal the registered `issuer_url` byte for byte, and the scheme and any trailing slash are part of that comparison. A difference of one character makes the token exchange fail with `401` `authentication_error`.

Pull the claim out of the token rather than trusting memory. With the JWT in the `JWT` shell variable, run:

```bash
jq -rR 'split(".")[1] | gsub("-";"+") | gsub("_";"/") | @base64d | fromjson | .iss' <<< "$JWT"
```

Compare the printed value with `issuer_url` character by character.